**Our outbound proxy only lets through paths we list. Which method and path does the OAuth credential diagnosis use?**

Allow this route for Claude Managed Agents:

```
POST /v1/vaults/{vault_id}/credentials/{credential_id}/mcp_oauth_validate
```

Two IDs go in the path. The first identifies the vault, which is the collection of credentials for one end user (`vlt_...`). The second identifies the `mcp_oauth` credential inside that vault (`vcrd_...`). You call it to find out why a token refresh failed. The response is an object whose `type` is `vault_credential_validation`, with a top-level `status` of `valid`, `invalid` or `unknown`. Vaults are in beta and require the `managed-agents-2026-04-01` beta header, so make sure the proxy forwards it.